Only about a dozen people at Tomás's company write grant applications, and they have a Claude Cowork plugin that bundles their skills for it. Tomás runs operations and owns the private marketplace, the catalog of company-approved plugins that an admin manages. He wants the grant writers to find the plugin easily without placing it on hundreds of colleagues who will never draft an application.

The publishing option that fits is **Available to install**. A Claude Cowork plugin published this way appears in the company Directory, and people can install it if they want it. The grant writers open their Directory, spot the plugin labeled as coming from their company, and install it. Everyone else can leave it alone. The other two options, Installed by default and Required, would both install it for everyone.